New to administering Claude Code, Yasmin copied `acme-guard`, the example policy mod from Claude Code's admin documentation, along with its test file. A policy mod is one an organization lists in `prependPlugins`, and it can refuse another mod before that mod loads. She wants to see everything working before she edits the rules, ideally without signing in anywhere.

The test file is saved as `acme-guard/tests/guard.test.ts`. In her shell, from the `acme-guard` directory, she runs:

```bash
claude plugin test
```

No session, sign-in, or network is involved. The file calls `tier('prepend')` to load `acme-guard` first and holds two tests. One checks that the policy stops `runner`, an inline mod that starts a process with `$.process.run`. The other checks that it allows `reader`, which starts none. Both pass with the example policy mod unchanged, and the command exits with status 1 if a test fails.